In the Claude API Rust SDK, `anthropic::StreamError::Event` stands for an API error raised in the middle of a stream, after a `create_stream()` request has begun. It has a `kind()` method that error-handling code can call. The SDK doesn't retry a stream after it starts, so this error is left for the application to handle.

```rust
let mut stream = client.messages().create_stream(params).accumulate().await?;
while let Some(event) = stream.try_next().await? {
    if let Some(text) = event.text_delta() {
        print!("{text}");
    }
}
```

The loop above is the stretch of a program during which a mid-stream error can occur.